**Changing the page size when listing External Storage**

Twenty results per page is the default when an organization's External Storage is listed through the Claude API's beta endpoint `GET /v1/organizations/external_storage`. A caller that wants bigger or smaller pages can choose any size from 1 up to 1000. The setting for this on List External Storage is the optional query parameter `limit`, shown here at its maximum:

```
GET /v1/organizations/external_storage?limit=1000
```